Anthropic's Business Associate Agreement (BAA) for HIPAA-ready commercial services covers only the single organization that accepted it. Its scope also leaves out certain features. The exclusions include Claude Console and Cowork in the cloud, along with features currently in beta, such as Claude in Office, Claude Design, Claude Slides, and Claude Docs. These names are examples of excluded features and do not form a complete list.